A safety reviewer reads an early report of nausea that began shortly after dosing, in a participant whose own condition could also cause it. He worries that a cautious rating now will be locked in once more is known.

The five-category example scale in the NIH/FDA protocol template of the clinical-trial-protocol skill, in Anthropic's anthropics/healthcare repository, has a category for this. **Potentially Related** means there is some evidence of a causal relationship, for example onset within a reasonable time after administration of the trial medication, but other factors may have contributed, such as the participant's clinical condition or other concomitant events. The rating can change. An adverse event rated only "possibly related" soon after discovery can be flagged as requiring more information and later upgraded to "probably related" or "definitely related", as appropriate.